# Timeline of a matter in the product-legal matter-workspace skill

The matter-workspace skill, part of the product-legal plugin in Anthropic's claude-for-legal repository, tracks each client engagement (a matter) from intake to archive in a folder named by its slug, a short lowercase identifier.

**Opening.** An intake interview captures what the user declares. No conflicts check is run, because conflicts are the practitioner's or firm's job. The matter's `history.md` is seeded as an append-only event log with the most recent entry at the top:

```markdown
## [YYYY-MM-DD] — Matter opened

Intake completed. Slug: `[slug]`. Status: active.
```

This first entry can also carry any initial context worth preserving beyond `matter.md`, the file that summarises the matter.

**Activation.** `/product-legal:matter-workspace switch <slug>` makes the matter current. The skill directs Claude to verify that `matters/<slug>/matter.md` is present, offering `/product-legal:matter-workspace new <slug>` when it is missing. Claude then rewrites the `Active matter:` line of the practice-level CLAUDE.md as `Active matter: <slug>` and displays the matter.md summary so the user can confirm it is the right one.

**Closing.** On `/product-legal:matter-workspace close <slug>`, Claude is told to confirm that the folder exists, add a "Closed" entry dated today to `matters/<slug>/history.md`, and move the folder from `matters/<slug>/` to `matters/_archived/<slug>/`. If that matter was active at the time, `Active matter:` is reset to `none — practice-level context only`.

**After closing.** The files are archived and not deleted. The skill does not enforce retention, and retention policy lies outside its scope.